Owen spent the afternoon debugging with Claude Code on his office desktop. Before leaving, he messaged himself the session's ID so that he could carry on from his laptop on the train. On the laptop, `claude --resume <session-id>` answers with `No conversation found with session ID: <session-id>` and exits with code 1, although the ID is correct.

Claude Code stores session transcripts, the saved records that a resume loads, locally. The transcript for Owen's debugging session is on the office desktop, so the laptop has nothing matching that ID. Even the widest lookup, which since v2.1.223 covers the current project and then all other projects, only searches the machine where the command runs. To continue the conversation, Owen resumes it on the desktop where it ran:

```bash
claude --resume <session-id>
```